**Code review: a Claude client inside an internal dashboard page**

A pull request adds a button to a staff dashboard. The button's browser code creates a client with the Anthropic TypeScript SDK (`@anthropic-ai/sdk`) and calls the Claude API directly:

```typescript
const client = new Anthropic({
  apiKey: "<team API key>",
  dangerouslyAllowBrowser: true
});
```

**Comment 1, blocking.** Please move this call to our back end and have the page talk to our server. The description says the dashboard is internal, but that doesn't change the guidance. Whoever can load the page can read the key out of its code, and a copied key works for everything it is allowed to do, not only for this button.

**Comment 2, on the option.** The SDK ships with browser support switched off to avoid exposing API credentials, and `dangerouslyAllowBrowser: true` is what switches it on. Setting the option doesn't guarantee that requests succeed. Certain organization and workspace settings, zero data retention (ZDR) among them, continue to reject browser requests with a 401 error.

**Comment 3, for local work.** If you want to develop or debug the call in a browser on your own computer, don't reuse the team key. Create a Developer API key that is scoped to a single workspace, pick a workspace with no production data in it, and give the key a short expiration at creation time.

**Requested outcome.** The shipped page contains no credential, and the server makes the Claude API request.